Five minutes is written `5m` when you configure a self-hosted Claude Managed Agents server, thirty seconds is `30s`, and an hour is `1h`; the number always comes with its unit, which makes it a duration. A count like two thousand is `2000`, never `+2000`, `02000`, or `2_000`, because integers allow digits alone. Several values for one setting are joined by commas in an environment variable and written in YAML list form in the settings file, the two notations of a list setting.